**Why a `tools/call` response may not be the tool's output**

The same `tools/call` request can produce the ordinary result on one occasion and a task handle on another, because a Model Context Protocol server decides per request whether to create a task. A client that opted into the MCP Tasks extension must cope with both. It recognizes the second case by `resultType: "task"`, which identifies the response as a `CreateTaskResult`. Handling both shapes is known as handling polymorphic results.